**We have lots of workspaces. Must a new Claude WIF rule name one of them, or can it cover the whole set?**

It can do either, but the create request has to say which. When you create a Workload Identity Federation (WIF) rule through the Admin API, include one of these fields:

- `workspace_id`, which enables the rule in that workspace as soon as it is created.
- `applies_to_all_workspaces: true`, which fits your case if the rule is meant for every workspace.

Leaving both out does not meet the endpoint's requirement. If only some workspaces need the rule, start with one `workspace_id` and add the others afterward through the `/federation_rules/{rule_id}/workspaces` subresource. A federation rule is the resource that binds an issuer to a service account, and the request authenticates with an `org:admin` OAuth token.